Naming an end customer's Amazon Bedrock project from the Anthropic Python SDK can't be done with the workspace ID argument, since that argument doesn't identify the project. An Enterprise Frontier Safeguards (EFS) request needs the project named along with its linked user profile. Because the SDK's `bedrock-runtime` client makes `InvokeModel` calls underneath, a platform using the latest SDK with its Bedrock package passes the project ID through `extra_headers`, under the name `X-Amzn-Bedrock-ProjectIdentifier`:

```python
from anthropic import AnthropicBedrock

message = AnthropicBedrock(aws_region="us-east-1").messages.create(
    model="us.anthropic.claude-fable-5-2",
    max_tokens=128,
    messages=[{"role": "user", "content": "Hello"}],
    user_profile_id="uprof_011CZkZCu8hGbp5mYRQgUmz9",
    extra_headers={"X-Amzn-Bedrock-ProjectIdentifier": "proj_abc123def456"},
)
```